The organizer of a small online auction wants the word "Live" drawn directly onto the presenter's camera picture. His contractor built the site on the Zoom Video SDK for Web, which offers the `VideoProcessor` class for intercepting and modifying video frames to make custom effects. The Zoom plugin's video-sdk/web skill, partner-built and published in Anthropic's knowledge-work-plugins repository, gives an example in a file named `video-processor-worker.js`:

```javascript
// video-processor-worker.js
class MyVideoProcessor extends VideoProcessor {
  processFrame(input, output) {
    const ctx = output.getContext('2d');
    ctx.drawImage(input, 0, 0);

    // Add overlay
    ctx.fillStyle = 'white';
    ctx.font = '24px Arial';
    ctx.fillText('Live', 20, 40);

    return true;
  }
}
```

The subclass implements `processFrame(input, output)`. It gets a 2D drawing context from `output`, copies the incoming frame onto it with `drawImage`, paints the overlay text on top, and returns `true`.